**On-call runbook: Claude API traffic is blocked and waiting is not enough**

*Trigger.* Claude API calls keep returning 429 and the on-call engineer must choose between backing off and escalating.

*Step A: look for `retry-after`.* When present, this header is a number of seconds. Hold the retry for that long, since an earlier attempt might fail. Its absence narrows things only partly. A 429 from the spend cap, the most an organization can spend on the API in a calendar month, never includes the header, but other 429 responses may omit it too.

*Step B: establish the configured limits.* The Rate Limits API returns current organization and workspace rate limits programmatically. It can also set rate limits for workspaces, so a workspace limit that is too tight can be changed there. A workspace limit cannot lift the organization's own limit, and per-workspace rate limit configuration is unavailable on Claude Platform on AWS.

*Step C: escalate if the organization needs more.*

| Situation | Action |
| --- | --- |
| Higher rate limits or a higher monthly spend cap | **Request tier increase** on the Claude Console Rate limits page, platform.claude.com/spending/rate-limits |
| Urgent need | Contact Anthropic support at support.claude.com, which can also raise limits |
| Claude Platform on AWS | **Request higher limits** on the same Rate limits page, for either rate limits or the spend cap |

*Step D (Claude Platform on AWS only): find someone with access.* The requester needs all three of these:

- the Admin role in the Claude Console
- the IAM action `ListAccountRateLimitIncreaseRequests`
- the IAM action `CreateAccountRateLimitIncreaseRequest`

Keep the names of people who hold all three in the on-call contact list.